Appointment reminders for a dog grooming salon are two sentences long, and the developer wants Claude Opus 5.5 to spend little reasoning on them. He first tried switching reasoning off in the Anthropic PHP SDK and got a 400. He then tried capping it at a small token count and got another 400.

Both attempts used `thinking:` values that this model rejects. On Claude Opus 5.5, Claude Opus 5.6 and Claude Sonnet 5.6, thinking is always on. `['type' => 'disabled']` returns a 400 at every effort level, so lowering the effort does not make it valid. A thinking budget such as `['type' => 'enabled', 'budgetTokens' => N]` returns a 400 too.

The control that works is the effort in `outputConfig:`, which sets thinking depth on these three models and defaults to `medium`. He drops the `thinking:` argument and adjusts the effort there.